**How Caylent Accelerate took shape: a sequence**

Caylent Accelerate is the agentic delivery system that the AWS consultancy Caylent uses for customer migrations. Anthropic's case study of the company describes its development in these steps.

**1. Internal use came first.** "We became our own first customer before we built anything for anyone else," the Caylent team said. The company reported daily Claude use by more than 85% of its 900-plus people. It also reported that DevBench, an internal harness for large engineering backlogs, compresses hundreds of hours of effort into 10 to 20.

**2. One constraint narrowed the model field.** Accelerate runs inside each customer's own AWS environment through Amazon Bedrock, so any model unavailable on Bedrock was excluded from the start.

**3. Testing settled the choice.** Caylent evaluated frontier models and fine-tuned open-source models on security, enterprise suitability and task performance. In those tests Claude stood out on instruction-following, on code generation across database dialects, and on reasoning over the long contexts that migrations produce. "In production, inconsistent outputs are expensive, and Claude's reliability was the deciding factor," the team noted.

**4. A homegrown harness proved the concept.** The first version of Accelerate depended on custom orchestration code. It was brittle, hard to maintain and slow to extend.

**5. The team rebuilt on the Claude Agent SDK.** The SDK is a collection of tools for building agents on top of Claude Code, and the rebuild gave Accelerate the same agent loop and tool infrastructure that powers Claude Code. Heavier orchestration frameworks added abstraction that the pipelines did not need. With the SDK, agent behavior could be defined directly in markdown, and orchestration logic stayed in prompts instead of application code. The result, in the team's words, was "faster to build, easier to iterate, and simpler to debug."